**Helping Claude find what it needs across many systems**

Questions that senior engineers can answer make the test of whether Claude finds the right information when work is scattered over many repos and tools. A wrong answer means the tool gets fixed or the old document gets removed. Ahead of that test, the team picks one real change, notes every place holding information on it (repos, the tracker and design documents, for example), and allows Claude to query them under existing access rules. All of this comes before any adjustment to review, according to Anthropic's article "The path to an AI-native SDLC," dated December 17, 2026.